**Q: We run several jobs against Claude's Plugins API. I figured each endpoint gets its own 300 requests a minute. Is that right for listing marketplaces?**

No, the budget is pooled. `GET /v1/organizations/plugin_marketplaces` is limited to 300 requests per minute, but every Plugins API `GET` request and every validation request draws from that same allowance. A job that lists marketplaces and another that runs validations count against one total.

The limit applies to the organization in which the key was created. If the key has no organization of its own, the parent organization is the one counted. Two keys created in the same organization therefore share the 300. To spend fewer requests on marketplace listings, raise `limit` above its default of 20; it goes up to 1000 items per page.